**Keeping an async call in `messages`**

An async tool call on the Claude API (a custom tool call first answered with `"status": "running"`) places two retention rules on the `messages` array. While the call runs, `messages` must include the call itself and every result sent for it. Once it has ended, the call and its first result have to remain as long as any later result of that call is still in `messages`.